**Q: We already run tres-rollup-rules for discovery. What does tres-rollup-review add that discovery doesn't do?**

An exact count per rule. In the TRES Finance plugin for Claude Code, the discovery step of tres-rollup-rules groups sub-transactions only at the (wallet, asset, direction) level. It never applies a single candidate's full filter combination: fees, method_ids, subtx_type, amount bounds, counterparty and excludeRollups together.

The tres-rollup-review skill applies that combination for each rule through the `subTransactionRollupRulePreview` query, which runs the TRES engine's real `query_sub_transactions`. Two things come from this. The exact match count feeds a zero-match gate, under which a rule that matches nothing must not be created. The review also gives overlap awareness before creation, so that the user only sees viable proposals.